Hiding Claude's reasoning from a Claude API response does not save money. A team that conceals the thinking text and a team that shows it pay an identical amount for the same thinking, since those tokens count as billed output in both cases. The setting that controls this visibility is the thinking `display` value. To spend less on thinking, a developer needs a different control, such as a lower effort level.